Rafael's code-review toolkit for Claude has grown into two skills, a few commands, an agent and a hook, all in one folder of a private GitHub repository. He is bracing to file a separate entry for each piece in Anthropic's directory, the catalog people browse inside Claude.

One submission covers it. A plugin bundle, the main thing developers submit to the directory, is a single listing for a plugin folder, and that folder can hold skills, commands, agents, hooks and MCP server references in any combination. The directory lists it as one plugin with all of its components. A bundle comes from a GitHub repository, and Rafael's has a catch: the repository must be public before the listing goes live. He opens the developer portal at claude.ai/directory/manage, selects **Submit new**, chooses **Plugin bundle**, and makes the repository public ahead of going live.